The Signals AI MCP Server is the server described in the Revvity Signals AI listing in the Claude marketplace. According to that listing, the server combines foundation-model reasoning with trusted scientific intelligence. The listing names Signals, ChemDraw and BioDesign as origins of that intelligence and adds "related scientific systems" without naming them individually.